The `files[]` field of Create Plugin Version (`POST /v1/organizations/plugins/{plugin_id}/versions`) in the Claude Plugins API carries a new Plugin version's files in one of two forms. One form is a separate part per file, whose filename is the file's path within the Plugin. The other is a single `.zip` or `.plugin` archive holding every file. With cURL, one file is sent like this:

```bash
-F 'files[]=@SKILL.md;filename=skills/review-pr/SKILL.md'
```

Only Claude Enterprise organizations without HIPAA readiness can use the endpoint; Claude Console organizations cannot.